Public channels are the default on the Model Context Protocol (MCP) Discord server, a server designed for MCP contributors and not meant for general support. SEP-994 (created 2025-07-17) lists what they cover: open community engagement and collaborative development, discussion of SDK and tooling development, Working Group and Interest Group discussions, community onboarding and contribution guidance, and office hours and maintainer availability.